Five failure cases separate the reference custom tool loop from the simpler streaming loop that TypeScript clients can use for custom tools in Claude Managed Agents (beta). The reference loop handles all of them:

- a dropped event stream
- a restart of the client
- an error from a tool
- a send that fails
- an interrupt that closes a call before the tool starts

The simpler loop doesn't handle the first two, stops on the third and fourth, and still runs the tool in the fifth.